**Turning a `file_id` into a local file with Python**

Once a Claude Messages API response reports the ID of a PDF or workbook made by an Agent Skill, three Python SDK steps put it on disk: look up its name, fetch its content, and write the content under that name.

```python
name = client.files.retrieve_metadata(file_id=file_id).filename
client.files.download(file_id=file_id).write_to_file(name)
```

The name comes from the Files API metadata. Fetching is the job of `client.files.download`, and saving is done by `write_to_file` on the object that the download call returns.